A finance manager linking an OKX account to Tres Finance faces several credential fields and wants to know which are sensitive and which she can leave blank. The tres-wallets-upload skill, part of the TRES Finance plugin for Claude Code, gives Claude two labelling rules for step EX-3, the step in which exchange credentials are collected in conversation.

The first rule looks at the field's key. Where `field.name` contains "secret", "private", "signing" or "passphrase", Claude is told to note that the value will be stored securely.

The second rule concerns fields that are not required. Claude is told to label them clearly as `(optional)`, and the skill names an OKX sub-account as an example. Reading the prompt, the manager can see which values carry the secure-storage note and which, like the sub-account, are marked `(optional)`.